A survey analysis tool has one helper function that attaches the current client's access token to every Claude API call. It works for ordinary requests. When the developer points the helper at Message Batches to process responses in bulk, the call fails with 403 `permission_error` and no error code.

The token comes from linked billing, a beta Claude Platform OAuth feature in which a client links its Claude organization to the app and pays for requests. Some endpoints don't take a customer's access token, and Message Batches is one of them. Using the token on such an endpoint gives this 403.

The developer should send these calls as the app's operator service account, the service account that operates the OAuth app. For Message Batches, the requests in the batch must also be billed to the developer's organization, because batch requests can't bill a customer.